**Showing users a diff of Claude's sandbox edits**

An interface that displays Claude's edits as a diff can read one directly from the Claude API code execution tool. The diff arrives in `lines`, next to `old_start`, `old_lines`, `new_start` and `new_lines`, in a `text_editor_code_execution_str_replace_result`:

```json
{
  "type": "text_editor_code_execution_str_replace_result",
  "old_start": 3,
  "old_lines": 1,
  "new_start": 3,
  "new_lines": 1,
  "lines": ["-  \"debug\": true", "+  \"debug\": false"]
}
```

Whether a created file was already there is reported by `is_file_update` in `text_editor_code_execution_create_result`. The text Claude read comes back as `content` in `text_editor_code_execution_view_result`, accompanied by `file_type`, `num_lines`, `start_line` and `total_lines`.